**Q: Code review question. A teammate's PR adds the Managed Agents reference custom tool loop but leaves `@anthropic-ai/sdk` pinned below 1.19.0. Should I block it?**

Yes, ask for the version bump. The reference custom tool loop is the production-oriented TypeScript client pattern for Claude Managed Agents: it follows a session's events, gets approval for custom tool calls that need it, runs the tools and sends back results. It needs `@anthropic-ai/sdk` 1.19.0 or later, because 1.19.0 is the first release that has permission policies on custom tools. Those policies are what give a custom tool call its `evaluated_permission` outcome of allow, ask or deny. Any release older than 1.19.0 lacks them, so the reference loop does not work there. Have the PR move the pin to 1.19.0 or a newer version.